Configuration shows what could go wrong in a system, while metrics show what did go wrong, so the data should be queried before any theory is formed. Anthropic's On-Call Kit marks this lesson as promoted to rule 5 of its CLAUDE.md. The sample behind it lists the root cause as "config review before data review" and has no fix, being a process lesson. It appears as an example `#process` entry in the kit's incident log template, `lessons.md`.